Mac users setting up a self-hosted worker for Claude Managed Agents (beta) meet two path problems in a row. First, the read-only root volume blocks `mkdir` from making `/workspace`, so the directory belongs at `~/workspace`. Second, the SDK leaves `~` unexpanded, so that short form can't be given to the worker as written. Wherever `/workspace` would appear, substitute the complete path shown by this command:

```bash
echo ~/workspace
```